**Questions and answers: Claude Tag paperwork, setup and the October 2026 webinar**

*Which event covered Claude Tag in an incident channel?*
Anthropic's webinar "Claude Tag on-call: A new teammate in your incident channel." It was scheduled as a 45-minute session, 10:00–10:45 AM PT, on Oct 15, 2026. Claude Tag is Claude in Slack as a teammate.

*Where do the written records of an incident come from?*
Anthropic's webinar description names three of them: handoffs, incident summaries and postmortem drafts (a postmortem being the review written about an incident). All three, it says, come out of the Slack thread where Claude Tag is working. How that happens was one of four items listed under "What you'll learn."

*Where is Claude Tag set up, and how long does it take?*
The description says that setup is done from settings and can be completed in one sitting.

*Was setup part of the session?*
Yes. The webinar was planned to finish with a walkthrough of setup, so that attendees could do the same on their own channel the next day.

*Did the agenda address administrators?*
It did. What admins control was listed in the same agenda item as setup. The description names the topic without listing the individual controls.